An infrastructure engineer at a real-estate listings company keeps the encryption keys for her services in the company's key management service. A listing-description generator built on Claude is next, and she wonders whether its stored safety records can follow the same habit.

They can. With Enterprise Frontier Safeguards (EFS), the beta Zero Data Retention offering for eligible organizations using Claude's most capable models, data is encrypted with one of two keys: the customer's own key or an Anthropic-managed key. The customer's key is the recommended choice for EFS, which matches her practice.

Using her own key doesn't depend on picking EFS. The default option, Anthropic managed, where data sits in Anthropic-managed storage, likewise supports either an Anthropic-managed key or the customer's key. One limit applies in her EFS bucket: Sealed Safety Data (prompts, responses and model reasoning) is encrypted in Anthropic's format, and her team can't read it.